`message.ToParam()` converts a Claude reply into a form that can be appended to a `[]anthropic.MessageParam` slice in the Anthropic Go SDK. It is the link between turns of a conversation: the reply is appended, the next user turn follows, and the entire slice is sent again.

```go
messages = append(messages, message.ToParam())
messages = append(messages, anthropic.NewUserMessage(
	anthropic.NewTextBlock("My full name is John Doe"),
))

message, err = client.Messages.New(context.TODO(), anthropic.MessageNewParams{
	Model:     anthropic.ModelClaudeOpus5_6,
	Messages:  messages,
	MaxTokens: 1024,
})
```